**Test plan: one check per standard for a Linked billing integration**

This plan covers an app that uses Linked billing in Claude Platform OAuth, where a customer links its Claude organization so that requests bill that customer. The service is in beta, so rerun the plan when behavior changes. Six standards underpin it, and each gets a test.

| Standard | Test | Expected result |
| --- | --- | --- |
| OAuth 2.0 (RFC 6749): authorization code flow, token endpoint, error responses | Decline on the approval page | The redirect carries `error` set to `access_denied` |
| PKCE (RFC 7636) | Omit the PKCE challenge | `invalid_request` |
| Pushed authorization requests (RFC 9126) | Open the approval page with a `request_uri` that was already used | An error page, with no redirect |
| Issuer identification (RFC 9207) | Inspect an approved and a declined redirect | Both include `iss` |
| Token revocation (RFC 7009) | Revoke with two identifiers at once | `invalid_request` |
| JWT client authentication (RFC 7523) | Send an unknown client ID to the token endpoint | `invalid_client` |

Three notes guide the test authors.

- PKCE has no optional path. Every authorization request needs it, with the `S256` method. A wrong `code_verifier` at the code exchange gives `invalid_grant` and uses up the code, so each run needs a fresh one.
- Linked billing requires the pushed request. The back end delivers the authorization parameters to `auth.claude.com` first, and the browser redirect uses the `request_uri` that comes back.
- Revocation accepts more than a token. Write three passing cases against `https://auth.claude.com/v1/oauth/revoke`: one with `token`, one with `connection_id`, and one with `user_profile_id`.